Halving the token bill is possible through the Batch API, which discounts both input and output by 50%. A base rate of $10 input and $50 output per million tokens drops to $5 and $25. That base rate belongs to Claude Mythos 5.1, the model for organizations verified by Anthropic. Lower base prices apply to Claude Fable 5.2 at $8 / $40, Claude Opus 5.6 at $4 / $20, Claude Sonnet 5.6 at $2 / $10, and Claude Haiku 5.5, which starts from $0.10 / $0.50.